**Isn't Cmd+K in Claude Docs only for making a new link? I need to change the address of one that's already there.**

It handles existing links too. Cmd+K on Mac (Ctrl+K on Windows) is the Link shortcut in Claude Docs, and when the cursor is inside a link, it opens that link's actions. There are four of them: open, copy, edit, and remove. To change your link, move the cursor into the linked text, press Cmd+K or Ctrl+K, and choose edit.